**How to run clinical-note-extract from request to report**

The clinical-note-extract skill, part of the healthcare plugin in Anthropic's anthropics/healthcare repository, gives Claude one four-step procedure (define schema, extract, validate, report) that serves a single note or many.

**Define the schema.** Read `references/01-define-schema.md` and write each field as `{desc, finding?, check?}`. Use `desc` to say what to look for in the note's own terms, set `finding: true` when the assertion should be classified, and use `check` to state how the value will be validated. Confirm the schema with the user before extracting anything.

**Extract.** Notes may arrive as pasted text, file paths, a directory, PDFs, a FHIR connector or a database query. Resolve each one to plain text, then call the saved workflow, which assigns one isolated worker to each note:

```
Workflow({
  scriptPath: "<this skill dir>/workflows/extract-batch.js",
  args: {
    notes:  [{id, text}, ...],     // one or many
    schema: <the schema from step 1>,
    rules:  <Read references/rules.md verbatim>
  }
})
```

**Validate.** Check each span, the quoted passage behind a value, and run every field's `check`.

**Report.** Read `references/03-review.md` and produce one row for each (note, field) pair:

```
note_id | field | value | presence/temporality/experiencer | span | check
```

Beneath the rows, add the completion summary. It counts fields requested, populated and null, shows what passed and what was flagged for each `check.kind`, and names any terminology `via` that had no connector. The skill instructs Claude never to let a failed check or an unverified span pass silently.